A small agency sells the same Python catalog-description tool to retailers, and each retailer reaches Claude through a different cloud. The build engineer is writing one install line per customer and wants to avoid guessing package names.

The Anthropic Python SDK covers these clouds with pip extras on the single `anthropic` package:

```bash
# Amazon Bedrock
pip install "anthropic[bedrock]"

# Claude Platform on AWS
pip install "anthropic[aws]"

# Claude Models on Google Cloud (Google managed)
pip install "anthropic[vertex]"

# Claude Models on Google Cloud (Anthropic managed)
pip install "anthropic[google_cloud]"
```

Amazon and Google each have two offerings with separate extras, so the cloud's name alone doesn't settle the choice. Microsoft Foundry needs no extra at all: its support is part of the base package, and `pip install anthropic` is enough for that customer.